Players of a narrative video game talk to characters driven by several Claude models, and the studio's lead programmer keeps a spreadsheet of which character uses which. He wants declined lines of dialogue re-sent to another model automatically and must check each row for eligibility.

Client-side fallback, the beta SDK middleware that retries a refused request on the next model in a developer's list, supports twelve models:

- Fable: `claude-fable-5-2`, `claude-fable-5-1`, `claude-fable-5`
- Mythos: `claude-mythos-5-2`, `claude-mythos-5-1`, `claude-mythos-5`
- Opus: `claude-opus-5-6`, `claude-opus-5-5`, `claude-opus-5`
- Sonnet: `claude-sonnet-5-6`, `claude-sonnet-5-5`
- Haiku: `claude-haiku-5-5`

A shopkeeper on `claude-sonnet-5-5` and a villain on `claude-fable-5-2` both qualify. The programmer sets the middleware once on the client and sends the dialogue requests through the SDK's beta Messages methods, since the feature works only on the Messages API.